`end_turn` is the value seen most often in `stop_reason`, the Claude Messages API field that explains why generation ended. It means that Claude completed its response naturally, so the application can use the output. This Python SDK example with `claude-opus-5-6` checks the value and then prints each text block.

```python
client = anthropic.Anthropic()

response = client.messages.create(
    model="claude-opus-5-6",
    max_tokens=1024,
    messages=[{"role": "user", "content": "Hello!"}],
)
if response.stop_reason == "end_turn":
    for block in response.content:
        if block.type == "text":
            print(block.text)
```